# Design note: where a new MCP tunnel connect token is stored in Claude Enterprise

The connect token that an MCP tunnel's tunnel client reads at startup is visible only once, when an Owner creates it. It travels from the Owner through a secrets manager, and the recipient records its expiry. Storage then depends on the deployment.

**Helm with a self-managed Secret.** The token goes into a fresh, timestamped Secret, leaving the old Secret in place:

```bash
(
  printf 'Connect token: '; read -rs TOKEN; echo
  [ -n "$TOKEN" ] && printf %s "$TOKEN" |
    kubectl -n mcp-tunnel create secret generic "tunnel-connect-$(date +%Y%m%d%H%M)" \
      --from-file=connect-token=/dev/stdin
)
```

`read -rs` takes the value silently, and standard input carries it into the `connect-token` key. `kubectl` reports the Secret's name. Use your own install name if it is not `mcp-tunnel`.

**Docker Compose.** The token lives in the file `data/connect-token`, written from the deployment directory:

```bash
(
  sudo -v && printf 'Connect token: ' && read -rs TOKEN; echo
  [ -n "$TOKEN" ] && printf %s "$TOKEN" |
    sudo install -m 0400 -o 65532 -g 65532 /dev/stdin data/connect-token &&
    sudo ls -l data/connect-token
)
```

The file gets mode `0400`, with owner and group `65532`. A good write shows the current time and a size greater than zero.

The two approaches differ in what happens to the previous token. Helm adds a Secret next to the old one, whereas the Compose command replaces the stored value. On Compose, make sure the secrets manager holds the old token before writing, and retain it there until it is revoked.